**Do I still set a token budget to turn on thinking in the Claude API?**

*I learned to enable Claude's thinking with a `budget_tokens` number. Is that still how it's done on the newer models?*

That's the form for older models. On Claude Fable, Mythos 5/5.1/5.2, Opus 4.6+ and Sonnet 4.6+, configure thinking with `thinking: {type: "adaptive"}`, known as adaptive thinking. Older Claude models use `thinking: {type: "enabled", budget_tokens: N}`, with `N` as the token budget. In the Python SDK, a streaming request to Claude Opus 5.6 with adaptive thinking looks like this:

```python
with client.messages.stream(
    model="claude-opus-5-6",
    max_tokens=64000,
    thinking={"type": "adaptive"},
    messages=[{"role": "user", "content": "Analyze this problem"}]
) as stream:
    for text in stream.text_stream:
        print(text, end="", flush=True)
```